The Bloomberg Law plugin for Claude opens up a collection of court dockets that covers both federal and state courts. Its Claude marketplace listing calls that collection "market-leading," which is the listing's own description. Access comes by connecting Claude to Bloomberg Law MCP, after which users can search the dockets and retrieve docket details and filing information.